An optometry chain's developer keeps a short checklist for new capabilities in an exam-notes assistant that handles protected health information (PHI). The checklist has one question: does Anthropic rate this Claude API feature as eligible for zero data retention (ZDR)? If so, he ships it.

The checklist asks too little, because ZDR eligibility and coverage under a Business Associate Agreement (BAA) are separate matters. The web fetch tool would pass his test, since Anthropic's feature eligibility tables mark it "Yes" for ZDR. The same tables mark it "No" for HIPAA, and the HIPAA Implementation Guide lists it as not covered.

Before PHI goes through any feature, he should read its HIPAA rating in the tables and also check the HIPAA Implementation Guide at https://trust.anthropic.com/resources for what the BAA covers. The signed BAA itself is the official record of covered features.